**Access and refresh tokens in Claude's Office add-in**

Access and refresh tokens, which Claude's Office add-in obtains by exchanging an OAuth authorization code after Google sign-in for Vertex AI or MCP connector authorization, are held in browser storage inside the Office add-in sandbox. The add-in presents the access token only to the inference endpoint or MCP server it was issued for. It presents the refresh token only to the OAuth token endpoint. These tokens never reach `pivot.claude.ai`.